A help-desk product sorts incoming tickets with Claude Haiku 4.5. Its config file still holds the long model string from Amazon Bedrock, along with a helper that adds `us.` or `global.` to the front. The team is moving to Claude Platform on AWS, the Anthropic-operated offering, and wonders what to keep.

Claude Platform on AWS names models plainly. The same model is written three ways:

- Claude Platform on AWS: `claude-haiku-4-5`
- Amazon Bedrock `bedrock-mantle`: `anthropic.claude-haiku-4-5`
- Amazon Bedrock `bedrock-runtime`: `anthropic.claude-haiku-4-5-20251001-v1:0`, with a `us.` or `global.` inference profile prefix

The ticket sorter should set its model to `claude-haiku-4-5` and retire the prefix helper, because those prefixes belong to `bedrock-runtime` IDs. A team coming from `bedrock-mantle` has less to strip, since removing the leading `anthropic.` gives the new ID for this model.